**Decision guide: picking JSON Schema keywords for a Claude tool argument**

On the Claude API, a tool definition has a `name`, a `description` and an `input_schema`. The `input_schema` is a JSON Schema object that tells Claude what arguments to pass. The table matches kinds of data to keywords, using fields from a `create_calendar_event` tool.

| The argument is | Write | Field |
|---|---|---|
| free text | `{"type": "string"}` | `title` |
| a moment in time | `{"type": "string", "format": "date-time"}` | `start`, `end` |
| a list of addresses | `{"type": "array", "items": {"type": "string", "format": "email"}}` | `attendees` |
| a group of related settings | `"type": "object"` with its own `properties` | `recurrence` |
| one of a few fixed values | `{"enum": ["daily", "weekly", "monthly"]}` | `frequency`, inside `recurrence` |
| a whole number of at least one | `{"type": "integer", "minimum": 1}` | `count`, inside `recurrence` |

**Mandatory or optional?** List the mandatory fields in `required`. The calendar tool uses `"required": ["title", "start", "end"]`, which leaves `attendees` and `recurrence` optional.

**What does an optional field look like in practice?** Given "Schedule a 30-minute sync with alice@example.com and bob@example.com on Monday, March 30, 2026 at 10am," the expected `input` from `claude-opus-5-6` includes one optional field and skips the other:

```text
{'title': 'Sync', 'start': '2026-03-30T10:00:00', 'end': '2026-03-30T10:30:00', 'attendees': ['alice@example.com', 'bob@example.com']}
```

**Schema or description?** The two fields do different jobs. The schema describes the shape of the arguments. Whether Claude calls the tool at all depends on the user's request and the `description`, which for this tool reads "Create a calendar event with attendees and optional recurrence."